# Controls, callbacks, and keys in Claude Code mods

A mod is a plugin that can draw its own interface in Claude Code. Three of its elements accept input: `Button`, `Input` (a text field), and `Select` (a dropdown). When the user presses, types, or picks, Claude Code calls the callback attached to that control, and the callback runs in the mod's module.

The callbacks differ by control. `Button` takes `onPress(e)`, and `e.surface` names the app the press came from. `Input` has two, `onSubmit(value)` and `onInput(value)`. `Select` takes `onSelect(value)` and reads its choices from `options`, a list that needs at least one choice and unique values, such as `[{ value: 'sm', label: 'Small' }, { value: 'lg', label: 'Large' }]`.

Each control also has a key that identifies it. For `Input` and `Select`, the `key` prop is required. A `Button` may omit it when it has a `label` prop or a single string child, and that label or string then serves as the key. A test uses the key to press a control or type into it.

Keys matter to other mods too. Before a callback runs, Claude Code fires `ui.press`, `ui.input`, or `ui.select`, with the key in `e.element`. A hook in a different mod can run for that event. Such a hook sees the text the user typed into your `Input`, can change it, and can stop your callback from running. It can't press your buttons, because the mods API offers no method for that.